**Two frames of reference in one application**

An application that gives Claude both a desktop and a browser has two separate pixel spaces to handle. One is the screenshot of the whole desktop, and positions in it come from the computer use tool. The other is the viewport in which a webpage is displayed, and positions in it come from the browser use tool, declared as `browser_toolset_20260801`. Sharing a Messages API request leaves the two tools independent of each other.